**Before and After: Rewriting an Eval Audit Report**

A reviewer audited a colleague's eval for a Claude API ticket-routing feature and drafted this report.

> *Draft:* "The README says the grader is exact-match, which is wrong. The categories are unbalanced. Fix both."

The draft has three weaknesses. It rests on the README, whereas each check should examine the code, config and data that actually run. It never says whether the eval runs, which is the first thing to settle, either by executing a handful of cases end-to-end or by finding a recent results file. And it issues verdicts. The author of an eval almost always knows reasons for choices that look mistaken from outside, so findings work better as observations and suggestions.

> *Revision:*
>
> **Does it run?** Yes. Five cases completed end-to-end.
>
> **Cases.** A script over the full set reported exact- and near-duplicate rates, category balance, and length distributions for prompts and expected answers. Duplicates and lengths look unremarkable. One category holds most of the cases. Does that mirror real traffic on purpose? If not, rebalancing may be worth considering.
>
> **Harness design (is the scaffolding right?).** I read the runner code and have nothing to raise.
>
> **Grader design (is the scoring right?).** The grader code compares strings exactly, so a correct queue name in different capitalization fails. That may be intended if the router requires an exact name.
>
> **Metrics hygiene (are cost and latency measured correctly?).** I have not reviewed this area yet and will follow up.

In this case the author replied that the exact match was deliberate and the category skew was accidental, so only the case set changed.